**Decision guide: matching a Claude product to finance work**

Anthropic's deployment guide for financial services, announced on May 5, 2026, contains a product matrix that sets out when to use each of six offerings: Claude Chat, Cowork, Code, the Microsoft 365 add-ins, the Claude Platform, and Claude Managed Agents. The announcing article, "Deploying Claude across financial services," describes how firms were dividing their work among these products, and its description gives a first way to choose.

| If the work is... | Anthropic's article pairs it with... |
|---|---|
| Chat and research | Claude |
| A project that spans files and apps | Claude Cowork |
| Done by a quantitative or engineering team | Claude Code |
| Carried out in Excel, PowerPoint, Word, or Outlook | Claude for Microsoft 365 |
| Building and deploying a custom application or agent | The Claude Platform and Claude Managed Agents |

A team whose work falls in the last row has further material to consult. The guide presents 10 pre-built finance agent templates. The article names five kinds among them: pitch builders, market researchers, KYC (know your customer) screeners, general ledger reconcilers, and month-end closers.

The table gives only the pairings stated in the article. The full product matrix and the complete set of 10 templates are in the guide itself.